Writing a test case into a hillclimb `state.json` (claude-api skill, schema v2) calls for an identifier string, a prompt string and a map of outcomes keyed by variant id. Together they form an `Example`, under the names `id`, `prompt` and `results`. Each value in `results` is an array of `RepResult` records, one per repetition. Below, `v1` has an empty array, which is valid. Dropping `results` altogether is not, since the field is required.

```json
{
  "id": "case_04",
  "prompt": "Summarize the release plan.",
  "results": { "baseline": [{ "scores": { "correct": 1 } }], "v1": [] }
}
```